The Claude for Open Source Program is an offer from Anthropic to people who contribute to open-source software. Anthropic describes it as a way of saying thank you for the work that keeps the ecosystem running. Participants receive a free subscription to Claude Max 20x for 6 months. Contributors get it by submitting an application.